`workspace-<sandbox-name>` names the volume that stores a session's `/workspace` when self-hosted Claude Managed Agents runs on Kubernetes. The fixed prefix `workspace-` is followed by the name of the session's sandbox, and the pattern has no place for the session ID. Mounting this volume read-only is one way to copy the session's files, using a tool such as `tar` that doesn't follow symbolic links.